**Rules for a tool that returns tool_reference blocks**

*I'm drafting guidelines for teammates whose tools can return `tool_reference` blocks through the Claude Messages API. What should the rule be?*

Let the tool finish, answer the call with one final result, and put nothing next to the `tool_reference` blocks. Text, an image or a document beside them returns the 400 error `cannot be mixed with other content`. With async tools, the message changes: a running result (`status: "running"`) or a late result (one that follows an earlier result of the same call) returns ``a `tool_result` that holds a `tool_reference` block`` instead. That second error occurs even when a `tool_reference` block is the only content, because such a call accepts one result only.